**Q: Who writes the Oak content that Claude uses? I'd like to know whether subject specialists were involved before I rely on it.**

According to Oak National Academy's Claude connector listing, subject experts both write the content and quality-assure it. The listing puts this under the heading "Made by teachers, for teachers" and says it holds for all of Oak's resources. Oak's argument is that this lets Claude "work from a solid curriculum base rather than generating material from scratch." That claim is about Oak's own resources. What Claude produces is a separate matter: its outputs are AI-generated, Oak does not endorse them, and Claude will not always draw on Oak's content.